A progress bar in a legal-history research notebook advances each time a streamed fragment arrives from the Claude API. When the notebook asks Claude to condense the session, the bar never moves and the handler ends up with an empty summary.

The handler is waiting for events that do not come. With on-demand compaction, a beta feature using the `compact-2026-09-04` header, a streamed response delivers the `compaction` block in one piece. A single `content_block_start` event contains the full block, and `content_block_stop` follows it. The stream has no `content_block_delta` events at all.

So the notebook should take the summary and its signature from `content_block_start` and save the block unchanged. The handler also has to tolerate `ping` events, which may show up ahead of the start event or between the start and the stop.